**A pairing session: where is the whole reply? (Claude API, Go SDK)**

Two engineers are writing a Go job that streams a long answer from Claude and stores it afterwards.

**Priya:** The stream from `client.Messages.NewStreaming` is open. My plan was to call `GetFinalMessage()` on it.

**Tom:** The Go SDK's stream has no method by that name. You drive it with four: `Next()`, `Current()`, `Err()` and `Close()`.

**Priya:** None of those returns a message.

**Tom:** You build the message yourself. Start from an empty `anthropic.Message{}` and feed it every event.

```go
stream := client.Messages.NewStreaming(ctx, params)
defer stream.Close()
message := anthropic.Message{}
for stream.Next() {
    if err := message.Accumulate(stream.Current()); err != nil { log.Fatal(err) }
}
if err := stream.Err(); err != nil { log.Fatal(err) }
```

**Priya:** So `Close()` is deferred straight after creation, `Next()` controls the loop, and `Current()` supplies the event. Do we need both `err` checks?

**Tom:** Yes. `Accumulate` returns an error on each pass, so that one is tested inside the loop. `stream.Err()` is tested once, when the loop is over. After both, `message.Content` holds the complete response and you can store it.

**Priya:** Our tool-calling service has no accumulation code anywhere.

**Tom:** It uses the streaming tool runner, a beta feature created with `client.Beta.Messages.NewToolRunnerStreaming`. The runner builds its messages itself, and the service reads the last one with `runner.LastMessage()`. Your job uses a plain stream, so the `Accumulate` calls are yours to write.